Enrolled, in progress, completed and withdrawn are the four states that the Claude API distinguishes for an Academy Enrollment, the record of one organization member in one Claude Academy course. Every state has a variant of its own:

- Enrolled: `AcademyEnrollmentEnrolledStatus`
- In progress: `AcademyEnrollmentInProgressStatus`
- Completed: `AcademyEnrollmentCompletedStatus`
- Withdrawn: `AcademyEnrollmentWithdrawnStatus`

The type whose value is any one of these four variants is named `AcademyEnrollmentStatus`.